**Design mocked up a panel where Claude's reasoning summary scrolls by live as it thinks. Feasible on Opus 5.6 or Sonnet 5.6?**

The timing won't match that mockup on those two models. A thinking summary (the readable text you request with `"display": "summarized"` in the Messages API `thinking` object) can be shown in a stream, but Claude Opus 5.6 and Claude Sonnet 5.6 deliver it only once the reasoning has finished. The panel would have no summary to show during the thinking itself.

For that waiting period, use thinking titles, the feature meant for showing a short status line while Claude thinks. A workable design displays the status line first, then fills the panel with the summary when it arrives.